A video streaming service has Claude helping with incident response in Slack. A developer's script rewrites the instructions in each of Claude's configurations, and exactly one refuses, although the script listed and read it without trouble. It's the one that appeared when an administrator set up incident coverage.

That configuration is the on-call Bundle: the Claude Tag Bundle that claude.ai attaches as part of an on-call setup. The Claude Tag API, in beta and limited to Claude Enterprise organizations, lets callers list and read it. Changing its contents (instructions, repositories, plugins, credentials, or domain entries) returns `400` with `bundle_on_call`.

The script can keep reading this Bundle for its inventory, but it should skip the write when it sees that code. The edit belongs in claude.ai, so the developer should pass it to someone who can change a Bundle there.